Transcripts from Claude Managed Agents sessions persist until you remove them, since each session is a stateful resource. For that reason the Managed Agents beta, GitHub access included, is not eligible for zero data retention, abbreviated ZDR. The only case carved out from this is self-hosted Managed Agents running under Legacy ZDR.